**Admin CLI commands started failing right after a teammate edited the auth settings on our self-hosted Claude Managed Agents server. The diff shows `refuse_server_api_key: true`. Related?**

Very likely. With `auth.refuse_server_api_key` set to `true`, the server rejects the server API key on every route, and every admin CLI command that takes that key fails as a result. This is the setting's intended effect.

The default is `false`. The key lives only in the YAML settings file, so there is no environment variable to check. A value of `true` also needs at least one OpenID Connect issuer listed in `auth.issuers`. If you still depend on admin commands that take the server API key, set the value back to `false`, restart the servers, and confirm that they started.